A travel guide publisher wants forty city chapters updated in parallel, with some AI workers drafting and others checking the drafts. The developer fears two things: workers trampling each other's text, and a bill that grows with every helper launched.

Claude Opus 5 coordinates teams of subagents well. A subagent is a helper agent that receives part of the job from the coordinating model. Writer-verifier patterns, where one agent produces work and another checks it, are effective with Claude Opus 5, and there are few cases of agents overwriting each other's work.

The cost concern needs action. Claude Opus 5 delegates more readily than prior models, and delegation multiplies cost and time when applied to small tasks. For a cost-sensitive workload, the developer caps delegation, either by stating which scenarios warrant it or by setting a deterministic limit on how many agents can be launched.